The effort level in Claude Code is sent to the model as part of the request, alongside the prompt. The model was trained on how to behave at each level, and that learned behavior is baked into its frozen weights. Effort is considered on every turn and sets how thorough and certain Claude needs to be before it considers the task done. In Lydia Hallie's July 7, 2026 article, an illustration of one prompt at two effort levels shows the high-effort path generating roughly 7x more tokens to reach a higher-confidence answer.